The year 2015 marks the start of the Taiwanese procurement tenders and awards held by one open data service, which also carries Taiwan's registries of real-estate transactions, pre-sales and rentals. For procurement or property research on Taiwan, these records can be queried through Twinkle Hub, listed in the Claude marketplace on claude.com.